A conversation in the Claude Managed Agents beta API can show the model a URL in three ways: through a user message, through a custom tool's result, or through an earlier `web_search` or `web_fetch` result. When the `web_fetch` tool is restricted to URLs already shown like this, those sources can be narrowed one key at a time, with "all" as the default for every key. The object holding these keys is `BetaManagedAgentsWebFetchURLSourcesParams`.